**Dated tool types and their separate beta headers**

Dated tool types in the Claude Messages API keep whatever beta headers they require, including when they are defined by value in a `role: "system"` message. `inline-tools-2026-09-15` permits the by-value `tool_definition` but doesn't substitute for the tool's own header. If a server tool introduced this way requires a beta header, that header has to accompany every later request in the same conversation, beyond the request that first carried the definition.